An independent data consultant is choosing between Claude's two larger subscriptions and fears that the cheaper one leaves out things he depends on. He wants the coding tool, he likes getting to new releases ahead of the queue, and he would use credit toward calling Claude from his own scripts.

On those three points the plans match. According to Anthropic's Claude changelog entry of October 30, 2026, both the Ultra plan (formerly Max 20x) and the Max plan include Claude Code, priority access to new models and features, and monthly API credits. His decision can rest on price and usage. Max is $100 a month with five times the Pro plan's usage every five hours and every week. Ultra is $200 a month on the web with 10 times Pro's usage every week, and additional usage limits may apply.